**"Turn off" and "View"** are the two choices in a notice that Claude shows on Enterprise plans when a skill shared directly with you by a colleague arrives already turned on. A skill gives Claude specialized knowledge or a workflow, and a shared one can arrive enabled in this way if it passes Anthropic's automated checks. Should the skill change afterward, it may turn off until you review it and turn it back on.